**Security boundary (Claude Code and Agent SDK deployments)**

A security boundary is the line that separates components with different trust levels. In a Claude Code or Agent SDK deployment, the agent sits inside one such boundary, and a high-security setup can keep sensitive resources, credentials for example, on the other side of it. If something goes wrong in the agent's environment, whatever was placed outside the boundary stays protected. This principle applies to deployments that need more hardening than Claude Code provides by default.